**Ports on your own nodes need separate protection**

Services that listen on a Kubernetes node's own ports get no protection from the network policies around Claude Managed Agents (beta) sandbox pods. No kind of cluster is an exception. An operator who restricts sandbox egress, even down to a short list of hosts, still has to isolate the nodes separately. The install guide describes this work under "Node isolation you own", and it applies to every installation of Anthropic's `cma-sandboxes` Helm chart.